**Recording or Streaming for Zoom SDK video capture**

Choosing between a Recording approach and a Streaming approach is one of the questions in capturing video with the Zoom Windows Meeting SDK. Related ones are which permissions are required, involving the host and OAuth tokens, and how to capture audio as PCM. All three topics are handled in Raw Video Capture, a guide in the zoom-meeting-sdk-windows skill from the partner-built Zoom plugin in Anthropic's knowledge-work-plugins GitHub repository.